**Q: My habit with any broken Helm release is uninstall, then install fresh. Is that right for a Claude Enterprise MCP tunnel when I need setup to run again?**

Only in one case. Check the release history first:

```bash
helm history mcp-tunnel -n mcp-tunnel
```

If the sole entry is a failed revision 1, the first install failed. Uninstall, which keeps the `mcp-tunnel` Secret, and then install the chart again:

```bash
helm uninstall mcp-tunnel -n mcp-tunnel
```

A failed upgrade is handled differently: the release stays installed, and you run the same `helm upgrade` a second time. In any other case the release also stays installed, and you apply the change.

Whichever path you take, keep the `mcp-tunnel` Secret, because it can hold a certificate authority (CA) already on the tunnel. Substitute your install name if it isn't `mcp-tunnel`.